**`file:` and `javascript:` URLs in the browser toolset**

`file:` and `javascript:` are two URL schemes with direct effects in the beta browser toolset of the Python and TypeScript SDKs. Opening a `file:` URL lets Claude read files on the browser host. Opening a `javascript:` URL runs script in the current page, and this happens even when `javascript_exec` is off. Egress rules, the network restrictions placed on the container, stop neither. The SDK doesn't check schemes, so the driver must refuse these two unless you intend it to open them.